After every seasonal catalogue ships, designers at a furniture retailer are asked to paste their Claude conversations into a shared document for the retrospective. Half of them forget, and the developer who maintains the team's tooling wants a script that collects the material once the work is finished.

The retailer is a Claude Enterprise organization, and the Compliance API matches this timing. It acts after the fact, and the direction is pull: the developer's code calls Anthropic's API and retrieves records such as chats, files and projects for audit and export. Retrieval doesn't allow or deny anything, since the conversations have already happened. If the retailer wanted each transcript pushed as it arrives, Inference hooks offer that alternative to polling: Anthropic calls an HTTPS service that the organization runs before inference, and that service archives the transcript and always returns `allow`.